**How to authenticate SDK calls for Enterprise Frontier Safeguards customer-owned storage**

Enterprise Frontier Safeguards (EFS), which is in beta, offers customer-owned storage: a workspace's Sealed Safety Data is kept in a bucket in your own cloud account. The Admin API can register, check and attach an Amazon S3 bucket for it. Prepare your credentials this way before scripting those calls from the Go, Java, PHP, Ruby or Rust SDK.

1. **Obtain the right token.** Each request in the setup needs an access token with the `org:admin` scope, and the account behind that token must have the admin role.
2. **Put it in the environment.** Set `ANTHROPIC_AUTH_TOKEN` to the token.
3. **Remove the API key.** Unset `ANTHROPIC_API_KEY`. If the two variables are both present, the SDK sends the API key rather than your token.
4. **In Rust, enable the methods.** The Rust SDK's Admin API methods are turned on with a feature:

   ```bash
   cargo add anthropic --features admin
   ```

5. **Let the SDK handle the routine headers.** It attaches your credential and the `anthropic-version` header itself. External Storage requests (an External Storage is Anthropic's record of your bucket) also get `anthropic-beta: efs-2026-10-01` with no work from you.
6. **Add the beta value on certain workspace requests.** A workspace request that sets `inference_data_privacy`, as attaching and detaching a bucket do, doesn't receive that header automatically. Pass `efs-2026-10-01` to the SDK yourself.

The access token is short-lived. When a request comes back with a 401 error, get a new token and place it in `ANTHROPIC_AUTH_TOKEN`.